**I was told a Claude model switch never fails a request, but our failover just returned a 400. Is the thinking signature being rejected?**

Read the error text first. If it names a field of your `thinking` configuration, the 400 came from request validation: the target model rejects that setting. It is not a binding failure, and the signatures on your stored `thinking` blocks are not the cause. On the Claude API, blocks a model cannot read are dropped, not rejected.

Leave `messages` as they are, thinking blocks included. Deleting blocks would not address the rejected field and would lose the reasoning. Choose a `thinking` setting and message shapes that each model in the route accepts, and check this for every model your failover can reach.